**In their words: four customers on Claude Opus 4.6 for finance**

Anthropic's February 5, 2026 article "Advancing finance with Claude Opus 4.6" claimed that the model was substantially better than others in the market at financial reasoning, at multitasking, and at keeping focus over longer multi-step tasks. It quoted four executives in support.

**Aabhas Sharma, CTO, Hebbia**, spoke about presentations: "With Claude Opus 4.6, creating financial PowerPoints that used to take hours now takes minutes. We're seeing tangible improvements in attention to detail, spatial layout, and content structuring."

**Nico Christie, Co-Founder & CTO, Shortcut AI**, compared the model with its predecessor: "Real-world tasks that were challenging for Opus [4.5] suddenly became easy. This feels like a watershed moment for spreadsheet agents on Shortcut."

**Lloyd Hilton, Head of Hg Catalyst**, addressed Claude in Excel, the product that brings Claude Opus 4.6 directly into spreadsheets: "Claude in Excel powered by Claude Opus 4.6 represents a significant leap forward." He described using it across work from due diligence to financial modeling, "taking unstructured data and intelligently working with minimal prompting to meaningfully automate complex analysis."

**Ben Letalik, Sr. Director, Digital Transformation & Innovation, BCI**, described his organization as one of Canada's largest institutional investors and said: "Claude Opus 4.6's enhanced speed, precision, and capacity for complex tasks, like multi-tab analysis in Claude in Excel, unlock exciting possibilities for how we work."

The same article carried Anthropic's own qualification: users should continue reviewing Claude's outputs against their specifications, and for high-stakes work in particular, human judgment remains essential.